A chip-design firm runs Claude Code with zero data retention. While writing an onboarding note for admins, a developer drafts the line "notes you type when signing off on a security control are not kept."

That line is wrong. On the Security posture page in claude.ai, a sign-off is an attestation, and the page stores the answer to any question it asks as the attestation's comment, up to 2,000 characters. For each control, Anthropic stores the latest attestation and any comment saved with it. This holds even if the organization uses zero data retention for Claude Code, customer-managed encryption keys, or a HIPAA-ready Enterprise plan.

The Compliance API will not reveal the stored text: Activity Feed activities never include a comment, and the results endpoint returns none. The note should say that attestations and their comments are stored.